**Q: Building a terminal agent in Python. Which events do I print so users see both Claude's words and the tool arguments as they form?**

Two event types cover it. Loop over the stream from the Anthropic Python SDK's `client.messages.stream(...)`: `"text"` events carry prose in `event.text`, and `"input_json"` events carry a fragment of the tool input in `event.partial_json`.

```python
with client.messages.stream(
    model="claude-opus-5-6",
    max_tokens=64000,
    tools=tools,
    messages=messages,
) as stream:
    for event in stream:
        if event.type == "text":
            print(event.text, end="", flush=True)
        elif event.type == "input_json":
            print(event.partial_json, end="", flush=True)
```

Keep `end="", flush=True` so the pieces join up and appear at once. The `input_json` fragments arrive immediately for tools defined with `"eager_input_streaming": True`. That setting also turns off server validation of the input, so validate before executing.